**Looking over the CreateSession fields for Claude Managed Agents, I can't find `tools` or `skills` anywhere. Where did they go, and can a single session still differ?**

They live on the agent. In the Managed Agents beta, `model`, `system`, `tools`, `mcp_servers` and `skills` are top-level fields of the agent object, and the session simply points to an agent. They are not top-level fields of the CreateSession body.

For a change that applies to one session only, give the session's `agent` field the overrides form, `{type: "agent_with_overrides", id, version?, ...}`:

```json
{
  "agent": {
    "type": "agent_with_overrides",
    "id": "agent_abc123",
    "skills": [{ "type": "anthropic", "skill_id": "xlsx" }]
  },
  "environment_id": "env_abc123"
}
```

Any of those five fields can be overridden this way, and `version` is optional.